Logs from a genealogy research assistant show that users stop to dig through a census scan, for longer than 5 minutes, before about 1 turn in 20. The developer assumes that 5% is too rare to justify paying more to store the family-tree context for longer.

With prompt caching on the Claude API, the threshold was lower than that in Anthropic's 20-issue triage job. The 5-minute and 1-hour durations broke even at a median of about 3.3% of turns paused on Claude Sonnet 5, 3.1% to 3.2% on Claude Opus 5.5 (at `medium` and `high` effort), and about 3.1% on Claude Sonnet 5.5.

At 5%, the app sits above those figures, which points to the 1-hour duration. Each session's break-even share was computed from its turn-by-turn context sizes, so the developer should check the app's own context sizes alongside its gaps between requests.